Carlos reviews open-source pull requests and clones unfamiliar repositories daily. In his own user settings he told Claude Code not to read outside the project folder. Now he worries that a cloned repository could ship a settings file that switches his choice off.

It can't. The Claude Code setting `permissions.blockReadsOutsideWorkingDirectories` (v2.1.257 or later) is a Boolean, and a `true` in any settings file applies:

```json
{
  "permissions": {
    "blockReadsOutsideWorkingDirectories": true
  }
}
```

A value of `false` means the same as leaving the key unset, so the block still holds when another file sets `true`. A repository can turn the block on for itself, but it has no way to lift the one in Carlos's `~/.claude/settings.json`.

By default the key is unset, and reads outside the working directories then follow the session's permission mode.